An infrastructure engineer at a music-streaming startup connected the company's Amazon S3 bucket and encryption key to a Claude workspace that writes playlist descriptions. He wants to know who is actually using those two resources, and he isn't sure where to look.

With Enterprise Frontier Safeguards (EFS), in beta on Claude Platform, the answer is in the company's own logs:

- For the S3 bucket, he opens **Event history** in AWS CloudTrail in `us-east-2`. Each `AssumeRole` call into the IAM roles created during setup should come from the Anthropic AWS account named in the setup file.
- For the customer-managed key, he reads the key's audit log once the key takes effect. Calls from outside his team should come from the identity named on the setup page for the key's service.

If either log shows another caller, he contacts his Anthropic account team.